**Runbook: moving a live Sign in with Claude app to a new authentication vendor**

*Situation.* A live OAuth app for Sign in with Claude (beta) has its homepage on `example.com`, and its registered redirect URI, where the browser lands after sign-in, is on the old vendor's domain. The new vendor offers a URI on its own domain or on `login.example.com`. A logo change is already in review. The organization doesn't have invoiced billing, so its changes are reviewed.

*Check the homepage first.* Sending a change for review requires the homepage to be on a proven domain, one verified through a DNS TXT record. The only changes excused are those that just remove the homepage or logo. Here `example.com` was proven at publication, and proof doesn't lapse.

*Account for the open review.* While it lasts, any edit to the redirect URIs depends on that proven homepage, and each new URI that isn't local must be on a proven domain too. The old vendor's URI is already registered, so it can stay without proof.

*Evaluate the vendor-hosted URI.* It's non-local and lies outside the proven domain of the homepage or of any registered URI. On a live app, such an addition starts a review, and both the URI and the homepage must be on a proven domain. Unless the organization can prove the vendor's domain, this option is closed.

*Evaluate `login.example.com`.* Proof of `example.com` extends to its subdomains, so this URI meets the requirement with no new DNS record. Register it, switch over, and then remove the old URI.